**Q: Opus 5, Java SDK. Thinking disabled plus effort `MAX` gives a 400. Why?**

Claude Opus 5 doesn't allow that pairing. It accepts `ThinkingConfigDisabled`, the Java SDK type that turns thinking off, only when effort is `HIGH` or lower, meaning `LOW`, `MEDIUM` or `HIGH`. Combining it with `XHIGH` or `MAX` returns a 400.

You have two ways to fix the request. To keep thinking disabled, lower the effort on the `MessageCreateParams` builder:

```java
.outputConfig(OutputConfig.builder()
    .effort(OutputConfig.Effort.HIGH)
    .build())
```

To keep `XHIGH` or `MAX`, drop `ThinkingConfigDisabled`. With `.thinking(...)` omitted, Opus 5 runs adaptive thinking, where Claude decides when and how much to think.